**At what input length is it worth adding a step before Claude does the real task, and what should that step be? I feed it long technical manuals.**

The threshold to remember is 20k tokens. For tasks on documents longer than that, ask Claude to extract word-for-word quotes from the document first and only then carry out the task, whether that is answering a question about a manual or analyzing it.

Order matters here, since the quotes come before the work. Pulling verbatim passages up front grounds Claude's response in the actual text, which reduces hallucinations: statements that are factually wrong or that conflict with the document you provided. The quotes should be exact wording, not paraphrase. This lowers the risk rather than removing it, so validate any critical detail yourself.